A print shop runs its quote-writing agents with Docker Compose. The owner's nephew replaced the server API key last week, has just restored an older backup, and needs the server up without any sandboxes so that he can freeze two agents again.

With self-hosted Claude Managed Agents on Docker Compose, he starts the `cma-server` service and not the whole stack. The order and the terminal both matter:

- First, he sets `CMA_SERVER__API_KEY` to the new key in the `.env` file of the release he is starting. Otherwise, the old key works again.
- He uses a terminal where `ANTHROPIC_API_KEY`, `ANTHROPIC_AUTH_TOKEN` and `ANTHROPIC_BASE_URL` aren't set, because Compose passes them to `cma-server`.
- If he exported `COMPOSE_FILE` for the stack, he exports it in that terminal too.
- If the shop uses `docker-compose.scale.yml`, he also starts its load balancer, `lb`.